**I edited `tunnel.domain` in Git. Is it harmless to let Argo CD sync?**

*We bring our own CA for the Claude Enterprise MCP tunnel stack, and I figured a bad domain would just fail the sync.*

Don't count on that. Unless `setup.skip` is `true`, a full sync runs the setup component, and that component has no way to check your CA or your domain against the tunnel. A run that follows a change to `tunnel.domain`, or to the Secret holding your CA, can therefore hand running pods a certificate that the tunnel doesn't trust.

With your own CA, keep `setup.skip: true` after the first sync. For a new domain, use `false` only at the one full sync that corrects a wrong MCP tunnel domain or ID, then restore `true`.